**What omitting `include_inherited` does**

`include_inherited` is an option of Get Slack Channel in the Claude Tag API, which is in beta for Claude Enterprise organizations only. Leave it out, and the response contains just the values stored on the Slack channel itself. Any setting that the channel inherits appears as `null` in the JSON. The stored `enabled` value therefore isn't a reliable sign of whether Claude is on. For that answer, read what applies in the channel.